Priya runs a small business selling ceramic kitchenware on Amazon, and she already uses Claude to draft product descriptions and plan her week. She wonders whether she could also handle her Amazon advertising from the same place, setting up ads, adjusting them, and checking how they perform, instead of treating that as a separate chore.

The Claude marketplace lists a plugin for this purpose called Amazon Ads by Markifact. Its listing describes it as a way to "create, manage and report on Amazon Ads in Claude." Those three verbs match Priya's three needs: creating covers new ad campaigns, managing covers changes to running ones, and reporting covers performance. The plugin comes from Markifact, and its page is at claude.com/marketplace/plugins/amazon-ads-by-markifact. According to that listing, every change it makes waits for the user's approval.